An engineer comparing two Claude models for a database migration agent sees one trailing badly. Before announcing the gap, he notices that the test runner keeps rejecting that model's tool calls because of how they are formed.

For an eval hill-climb (`/claude-api hillclimb`) that compares models, failures get classified per model before any gap is quoted. A failure mode triggered by only one model, such as a tool-calling convention that the harness (the code running the eval) rejects from that model, is a harness bug. It confounds the comparison and does not show a capability difference. The report therefore gives the gap twice: once with those attempts included and once with them removed. The engineer sorts each model's failures by cause, identifies the attempts lost to the rejected convention, and publishes both figures so readers can see how much of the difference came from the runner.